**My orchestrator waits for `workflow_run.status_running` on every run after a budget increase, and sometimes it hangs forever. What am I missing?**

Not every run gets that event. After an accepted budget update on a Claude Managed Agents session (beta), only the workflow runs that the budget paused resume and receive `workflow_run.status_running`. A run that a `user.interrupt` paused stays paused and gets no such event from the update, even if the interrupt was sent while the session was already at its budget.

Those runs need two steps in order. Change or remove the budget first, because `user.message` is rejected with a 400 error while the session is at its cap. Then send a `user.message` asking the agent to continue its runs.